**Lifetime and status of `anthropic.messages.tool_runner`**

The `anthropic.messages.tool_runner` span, which the Anthropic SDK emits through OpenTelemetry for the Messages tool runner, ends when the loop ends. If the application stops the runner, the span's status is unset, meaning the step neither completed nor failed. An error raised by a tool's code does not end the loop. That tool's own span gets the status `ERROR`, and the runner carries on.